An engineer at a game studio wants to run quest-writing agents on the studio's own deployment. She looks for the instructions on running and rolling back such a deployment, but finds a notice about access.

What she is after is self-hosted Claude Managed Agents, and access to it has to be requested. The request goes through the studio's Anthropic account team, so her next step is to contact them.

There is a second possibility worth checking. If she already belongs to a Claude Console organization that has been given access, she can sign in to the Claude Console at https://platform.claude.com, switch to that organization, and then reload the documentation page she was trying to read. If none of her organizations has access yet, the account team is the route.